Three steps settle which Amazon Bedrock endpoint an existing `bedrock-mantle` application uses for Claude Opus 5.6. First, see whether the model appears in the supported models of `bedrock-mantle`. Second, if it is absent, verify that the features the application depends on (token counting, for instance) are supported after a change of endpoint. Third, send the requests through `InvokeModel` or `Converse`, the APIs of `bedrock-runtime`.